**HIPAA configured** is the label that Claude Desktop shows in its title bar under the HIPAA configuration, an organization setting on Claude Enterprise plans. To check for it on a managed computer after the configuration is applied, reload Claude Desktop or sign in again, then look at the title bar. On a Mac, open the sidebar to see the label.